A plant controller questions a figure of 486 good pieces in a production summary and wants to trace it to its origin. In the claude-for-manufacturing plugin, the consolidated dataset contract requires that a number's source always be named, so the trail should already be there.

Every tab of the dataset, the workbook that `data-consolidate` emits, carries two columns for this purpose. `source_system` says which kind of system supplied the row, and `source_ref` gives the file and row, or the connector record ID. The contract's worked example shows both on a `production_output` row:

```
Fairview,mes_export,prod-output-20260907.csv:412,2026-09-07T14:22:00-04:00,
matched,,WO-88201,WO-88201,PN-4471-B,PN-4471-B,,486,14,each,2
```

Here `mes_export` is the system and `prod-output-20260907.csv:412` is the file and row. When a skill reads a figure straight from a raw export, that figure carries its file and row in the same way.